An account, a date range and a journal-source filter together make up the general ledger (GL) query that has to back each activity line between a beginning and an ending balance. The query goes through a connector called the internal-gl MCP, and the instruction to Claude that follows is "Cite the query." This requirement appears in the roll-forward skill, part of the month-end-closer plugin in Anthropic's anthropics/financial-services repository on GitHub.